When requests to the Anthropic API fail right after a new key was made, one thing to check is credit. The Claude Console lets a user create an API key without any credit, yet requests keep failing until some is added. Credit is checked and added on the Console's Billing page.